On installation day, a hotel group's engineer copied the deployment folder for its housekeeping-server link to a spare disk, unencrypted. Months later the administrator issued a new token, and the copy was never touched again.

That copy falls short twice. A Claude Enterprise MCP tunnel on Docker Compose should have an encrypted backup of its `data/` directory, which holds the TLS key, the connect token and, unless you use your own server certificate, the certificate authority (CA) key. The backup must also be renewed after each new CA or token.

The hotel group's fix is to replace the plain copy with an encrypted backup of the current `data/` directory, then add "renew the backup" as the last step of any task that brings in a new CA or token.